A car-wash chain's Go tool summarizes customer reviews with Claude and also posts to one endpoint that has no typed method. The developer is unsure whether custom structs must be defined for the body and the reply.

They are optional. In the Anthropic Go SDK, `client.Post` accepts several kinds of value for an undocumented endpoint:

```go
var (
	params map[string]any
	result *http.Response
)
err := client.Post(context.Background(), "/unspecified", params, &result)
```

The outgoing `params` can be an object that `encoding/json` serializes (like this map), a `[]byte`, an `io.Reader`, or a "...Params" struct from the library. The incoming `result` can be an `*http.Response`, a `[]byte`, an object that `encoding/json` deserializes, or a model defined in the library. The call passes `&result`, and `"/unspecified"` is a placeholder path.